In two of the three ways to certify a Claude Enterprise MCP tunnel, the certificate authority (CA) key ends up inside the deployment. Those two are creating the CA yourself ("your own CA") and having the setup component create it with an Owner's setup token ("setup token"). Because the options are weighed in order and the first fit wins, the question about the key gets settled before either of them is considered. If the key has to be kept elsewhere, the answer is the option at the top of the list, "your own server certificate".